# On-call triage sheet for a multi-turn Claude API assistant

Match the report to a row, then open that row's page, listed below the table.

| Report | First suspect | What to establish |
| --- | --- | --- |
| "This request missed the prompt cache." | Unknown until diagnosed | Use cache diagnostics to learn why, with any beta header that it needs. |
| "The cache warm-up job was refused." | Pre-warming limits | Pre-warming rejects some things; see whether the request contains one. |
| "Cache hits fell under parallel load or after a change." | Concurrent-request timing or invalidation | Review both pitfalls in the prompt caching rules. |
| "Behavior changed after we edited an old turn." | Preserved thinking's prefix checks | Find whether this edit is checked on this model and what a failed check does there; handle both outcomes. |
| "A system message added mid-chat was not accepted." | Model support or a missing header | Only some models accept one, and the turn-scoped kind has its own beta header. Check the prompt cache effect as well. |
| "Thinking or progress updates don't appear in the stream." | Display option or model | Display options have beta headers and their own streaming behavior; confirm that the model writes progress updates. |

Pages by row:

- Row 1: `https://platform.claude.com/docs/en/build-with-claude/cache-diagnostics.md`
- Rows 2 and 3: `https://platform.claude.com/docs/en/build-with-claude/prompt-caching.md`
- Row 4: `https://platform.claude.com/docs/en/build-with-claude/preserved-thinking/prefix-checks.md`
- Row 5: `https://platform.claude.com/docs/en/build-with-claude/mid-conversation-system-messages.md`
- Row 6: `https://platform.claude.com/docs/en/build-with-claude/thinking.md`, which also explains how thinking relates to effort